**The tool result block**

A tool result block, identified by `"type": "tool_result"`, is how the Claude API carries a tool's output back to Claude. It tells Claude what happened when your application executed the tool, and it goes inside a user message. In Python, with `tool_use` as the block in which Claude requested the call:

```python
{
    "role": "user",
    "content": [{
        "type": "tool_result",
        "tool_use_id": tool_use.id,
        "content": "12:47:13",
        "is_error": False
    }]
}
```

Send it after the tool function has run.